**Q: I run a small ops team, and I'd like build results and server alerts to show up in Zoom chat, maybe sign-offs too. Is that the sort of thing the Zoom plugin's Team Chat skill has in mind?**

Yes, both ideas appear in its lists. The `build-zoom-team-chat-app` skill, part of the partner-built Zoom plugin in Anthropic's knowledge-work-plugins repository, names four notification use cases for Zoom Team Chat: CI/CD build notifications, server monitoring alerts, scheduled reports and system health checks. Your build results and server alerts match the first two.

Sign-offs belong to the skill's workflow category, which lists approval requests, task assignment, status updates and form submissions. For approvals, the skill sketches this pattern:

```
Request → Send card with buttons → User clicks → Update status → Notify
```